**One loop or two for `AllStreaming`?**

*I ranged over `runner.AllStreaming(ctx)` once and tried to treat each value as an event. That's evidently wrong. This is the streaming tool runner in the Claude API Go SDK.*

Two loops. With this beta runner, which builds each message and runs its tool calls for you, the outer range yields `events`, a sequence that you range over again to reach each individual `event`. Both ranges also yield an `err`, and you check it at both levels:

```go
for events, err := range runner.AllStreaming(ctx) {
    if err != nil { log.Fatal(err) }
    for event, err := range events {
        if err != nil { log.Fatal(err) }
        fmt.Print(event.Delta.Text)
    }
}
```

`runner` comes from `client.Beta.Messages.NewToolRunnerStreaming`. In your single-loop version, the value you were treating as an event was the `events` sequence.